**Waiting about 30 seconds for an Agent Battle bot to reconnect**

Roughly 30 seconds is how long to wait when an Agent Battle bot is retrying its link and `curl $EVENT_URL/api/config` shows the event server to be up; `./setup.sh --restart` follows only if the link stays down. The retries appear as `reconnecting in Ns` among the `[relay]` lines of `/tmp/mc-bot.log`. The link in question is the bot's outbound WebSocket to the event server. The `cwc-fix` command in anthropics/cwc-workshops identifies this case by a bot that answers locally while its relay status shows `"connected":false`.